**Q: I'm new to this. Once Claude is configured properly, do I need to think about the client side at all, like what we tell people when they hire us?**

Yes. Alongside contract terms, data retention and lawyer supervision, Anthropic suggests that lawyers using Claude review their own client-consent and engagement-letter practices. Several bar opinions address those practices, including ABA Formal Op. 512, the 2024 opinion that applies lawyers' existing duties to generative AI. This item concerns your firm's dealings with its clients, so it is a separate review from choosing a Claude plan or a retention setting. Anthropic's suggestion is not legal advice, and the right answer for your practice depends on your jurisdiction, your clients and your matters.